**Claude Code server-managed settings on a Team plan**

A Team plan applies Claude Code server-managed settings uniformly to all users in the organization. Group configurations, which give each group of members its own settings, require an Enterprise plan. An organization that is about to move from Enterprise to Team should prepare in two steps. First, an admin copies the settings that members need into the organization-wide configuration. Then the admin switches to organization-wide mode, from the banner on the Managed settings page in claude.ai, to apply that configuration to everyone.